**Q: My script calls `claude --resume` with `--output-format json` on a background session that's still running, and it exits with status 1. Why?**

Claude Code won't open a running background session when the command line has any of these:

* Piped or redirected input or output
* Flags that configure the session, such as `--permission-mode`, `--model`, or `--settings`
* Flags that read the output, such as `--output-format json` or `--json-schema`
* Flags that limit or rewind the run, such as `--max-turns` or `--max-budget-usd`

The same applies when agent view is turned off. In each case Claude Code sends nothing, prints how to open or stop the running session, and exits with status 1. Your JSON output flag is enough to trigger this. Adding `--fork-session` resumes a copy of the conversation instead.